**Which ID goes in which variable for an EKS pod?**

With the IDs for Claude API Workload Identity Federation in hand, an operator places each one in the container environment of an EKS pod that uses a projected service-account token. The `fdrl_...` value goes in `ANTHROPIC_FEDERATION_RULE_ID`, and the `svac_...` value goes in `ANTHROPIC_SERVICE_ACCOUNT_ID`. The organization's ID belongs in `ANTHROPIC_ORGANIZATION_ID`, and the token's path belongs in `ANTHROPIC_IDENTITY_TOKEN_FILE`. If the federation rule spans more than one workspace, the `wrkspc_...` value must be set as well, in `ANTHROPIC_WORKSPACE_ID`.